**Design note: who can change a doc in Claude Docs**

Claude Docs puts people and Claude in the same rich-text document, and a few rules govern how their work fits together.

*Ownership.* The creator of a doc is its owner. People the owner shares it with can view, comment on, or edit it.

*Claude's permissions.* Claude acts on a doc only when a signed-in person asks, and it always works with the permissions of that person. Whatever the requester isn't allowed to do, Claude can't do either. A teammate who has only view access therefore can't use Claude as a way to edit the doc.

*No locking.* Nothing in the doc is frozen while Claude works. People with edit access can click in and type at the same time as Claude and each other. Changes save automatically and show up in real time for everyone who has the doc open.

*Two ways to direct Claude.* A user can ask in the conversation, for example "Tighten the intro and add a risks section," and Claude edits the doc and reports what changed. The other channel is comments. Selecting text lets a user leave a comment for collaborators, and mentioning @Claude in that comment turns it into a request for an edit. Claude answers in the thread, makes the change, and says what it did and why.

*Attribution.* Every change is attributed to whoever made it. An edit typed by a person is credited to that person, and an edit made by Claude is credited to Claude.